**Champion Kit: hooks, MCP servers and exports**

The Champion Kit plugin for Claude Code adds no hooks and no MCP servers. Some of its commands can read through tools the user already has, such as `git`, the `gh` CLI or the user's connectors, and they are written to ask first. When a command exports data, the export goes to a new temp folder outside the repo, and the command deletes the files it made once it is done.